Gareth has administered Salesforce for years and is now picking up development work. He worries that a coding assistant will come with a long list of special commands to learn before he can ask for anything.

The Salesforce Development plugin for Claude Code takes plain requests. Its Claude marketplace listing tells users to describe what they want to build in natural language, with "no slash commands to memorize." Once the plugin is installed and a Salesforce DX project is open, Gareth can try the listing's example prompts:

- "Create an Apex service class to handle Account territory assignments"
- "Generate a custom object Project__c with fields for Name, Status, Due Date, and Owner"
- "Deploy my changes to the sandbox and run the tests"

The plugin does include slash commands such as `/login` and `/org`, but building work starts from a description like these.